A podcast network's developer notices that a date has moved. Last month her export showed that a producer passed his show-notes extension for Claude to the editing team in spring. Today the same row sits at the top with yesterday's date.

The export reads `granted_at` from `plugin_share` objects in the Plugins API for Claude Enterprise. A share records who the owner of a member-owned plugin gave it to. `granted_at` starts as the time the share was given, but if the owner later changes that share in claude.ai, the field becomes the time of the change. A recent change by the producer would explain the new date.

The jump in position follows, because `GET /v1/organizations/plugins/{plugin_id}/shares` (scope `read:plugins`) orders results by `granted_at` descending. A column titled "given or last changed" fits the field better than "first shared".